The `multiagent_20261001` type is the form of the `multiagent` block that supports dynamic workflows in Claude Managed Agents (beta), the feature that lets an agent write programs running many agents in phases. As JSON, the value that turns them on is:

```json
{"type": "multiagent_20261001", "workflows": {"type": "enabled"}}
```

On this type `workflows` already defaults to enabled, though the recommended practice is to write it out. Amazon Bedrock accepts only the older `coordinator` type, which can't start workflow runs.